**Getting grader explanations out of a plugin eval programmatically**

Someone who needs to see, run by run, how each grader judged a Claude Code plugin, with explanations and evidence, can read that from structured data. The same goes for the suite's configuration and all grader definitions. These details sit beside the usual pass/fail gating fields in the JSON document from `claude plugin eval`, available as `aggregate-result.json` or through `--json`.